**Choosing what travels with each Claude request**

A pottery studio's class scheduler uses small key-value labels, such as the kiln in use, that only its own services read. The developer wants Claude calls linked into the scheduler's traces and sees no reason to forward those labels.

The Anthropic SDK writes its tracing headers with your application's OpenTelemetry propagator, the component that puts trace information into outgoing headers. What you register therefore determines what the Claude API receives:

- The `traceparent` header, which carries trace context, requires the W3C trace context propagator to be registered.
- If the propagator also writes baggage (those key-value labels), the SDK sends your baggage with every request too.

Registering only the W3C trace context propagator gives the scheduler trace context without baggage. A `user.id` entry for identifying end users is also baggage, so it stays behind as well.